# Worked example: what Claude for M365 reports when something fails

Dana uses Claude for M365 in Word on Windows, and Luis uses it in Word on a Mac. Both sign in with Claude accounts. Three separate failures show three kinds of report.

**A conversation cannot be copied into storage.** The usage event for this failure has two memory figures: the device's RAM as rounded by the browser, and the most memory the browser allows the add-in's scripts, in 1 GB bands from under 1 GB to 4 GB or more. Office on Windows uses the WebView2 runtime, which is built on Chromium, so Dana's event shows a RAM value such as 8 GB and a band. Only Chromium-based browsers report these figures, so Luis's event gives both as unknown.

**An error goes uncaught.** A metric sent to Anthropic counts it, labelled with the Office app and platform and free of identifiers. The crash log record goes with the other logs, to Anthropic or to a custom collector. It has the error type, any HTTP status, the code location, the add-in's version, and a session ID, but no error text. Because Dana uses a Claude account, it is sent only if her organization's settings have loaded and allow third-party analytics. In a third-party platform deployment, it would be sent unless the Enterprise Admin Console manages the add-in.

**A tool fails and Sentry gets an error report.** The report for Luis carries his account ID, the error type, the code location, the failed tool's name, and details such as IDs and counts. It also lists contacted hosts, possibly including a connector's, and the add-in pages he visited first. His full user agent string names the operating system and usually the browser and its version.